**The `write:plugins` scope**

`write:plugins` is the scope that an Admin API key must carry to call Delete Plugin, the Plugins API endpoint at `DELETE /v1/organizations/plugins/{plugin_id}` in the Claude API. An Admin API key with this scope is the credential the endpoint accepts. The call it authorizes permanently deletes a Plugin and every version it holds, and the Plugins API is open to Claude Enterprise organizations only.